Whether an application calls Claude through the Claude API, Claude Platform on AWS, or Claude Models on Google Cloud (Anthropic managed), its agent can stay in the conversation while a slow tool runs for minutes. The capability comes through the Managed Agents API on all three platforms, is still in beta on each, and covers a set of models that varies by platform. It's named async tools in Claude Managed Agents, and a developer turns it on for one session at creation.